# Decision Guide: Getting Started with the Data Plugin for Claude

Data is a data analysis plugin in the Claude plugin marketplace. Starting a piece of work with it involves two choices: how the data reaches Claude, and which slash command (an instruction beginning with `/`) fits the task.

## Choice 1: Is there a data warehouse to connect?

**If yes, connect it.** A data warehouse is a central database kept for analysis. Snowflake, Databricks and BigQuery are supported by name, and any other SQL-compatible database qualifies too. The plugin's listing says that with a connection Claude will "query directly, explore schemas, and iterate on analyses end-to-end." A schema is the layout of a database's tables and columns.

**If no, bring the data by hand.** A connection is not required. Results from a SQL query can be pasted in, and files in CSV or Excel format can be uploaded for analysis.

## Choice 2: What is needed first?

- **An understanding of unfamiliar data.** Choose `/explore-data`. It builds a profile of a dataset, covering its shape and its quality.
- **An answer to a one-off question.** Choose `/analyze`, the command for ad-hoc data questions.
- **A query.** Choose `/write-query`. It writes SQL that is optimized and that follows best practices.

As an illustration, an analyst who has only an exported Excel file can upload it and run `/explore-data` to learn what it holds. A colleague whose team uses BigQuery can connect the warehouse instead, so that Claude runs the queries against it directly.